**Q: Claude Code on Vertex: "Could not load credentials". What do I check?**

Check one command and two environment variables. Confirm that this command has been run:

```bash
gcloud auth application-default login
```

Then confirm that both `ANTHROPIC_VERTEX_PROJECT_ID` and `CLOUD_ML_REGION` are set. Claude Code relies on the standard provider SDK when it talks to Vertex, so a credentials failure has the same fix as it would for any other GCP CLI tool. If you also use Claude Code with Bedrock, note that the checks there are different and use the AWS CLI.